The `ncr-writeup` skill in Claude for Manufacturing drafts an escape notification when containment places suspect parts at a customer, and it normally does so against the contractual clock. If the customer's contractual terms are unavailable, the skill still drafts the notification but leaves out a computed deadline, and it asks where the terms are recorded. Its instruction on the point is "Do not guess a window."